The Anthropic SDK repositories are published on GitHub, one for each of eight languages. Their names are `anthropics/anthropic-sdk-python`, `anthropics/anthropic-sdk-typescript`, `anthropics/anthropic-sdk-java`, `anthropics/anthropic-sdk-go`, `anthropics/anthropic-sdk-ruby`, `anthropics/anthropic-sdk-csharp`, `anthropics/anthropic-sdk-php` and `anthropics/anthropic-sdk-rust`. They hold Anthropic's SDKs for Python, TypeScript, Java, Go, Ruby, C#, PHP and Rust, in that order.